**Q: My agent runs on Opus 4.6 and is nowhere near the 1M-token limit. Why would I bother trimming context at all?**

Two costs depend on how much is in the context window, not on how large the window can get. One is context rot: as the number of tokens in the window increases, a model's ability to accurately recall information from that context decreases. The other is prefill latency, which also grows with the amount in the window. The 1M-token limit on Opus 4.6 and Sonnet 4.6 moves the hard wall, but it doesn't remove either cost. Keeping the working set lean is still worth doing, for example with the Claude API's tool-result clearing (dropping old, re-fetchable tool outputs) or compaction (summarizing earlier turns), both enabled through betas.